A user of Anthropic's claude-for-legal privacy plugin may ask to take a regulatory regime out of scope in their practice profile. Claude's instructions for that case are to keep the profile section, propose labelling the regime `[Not currently in scope]`, and describe which flagging will stop. The rule behind this, that a section of the profile is never deleted, is a guardrail of the privacy-legal skill `/privacy-legal:customize`.